**We put PgBouncer in front of our database to pool connections. Can I upgrade self-hosted Claude Managed Agents to 0.20.0 first and sort out any pooler trouble afterward?**

Not if PgBouncer runs in transaction mode. In that setup, you have to change how your servers connect to the database before you upgrade. Skipping that step can end sessions permanently, so fixing it later may be too late for the sessions affected.

The same applies when you didn't install PgBouncer yourself: Azure's built-in PgBouncer counts too. Find out which mode your pooler uses while you plan the maintenance window, and make the connection change ahead of it.